Claude for Manufacturing, a plugin in Anthropic's claude-plugins-official repository, includes a principle titled "Your data stays yours." According to the plugin's README, this limits both directions of access: its skills read what they need for the run in hand, and they write only what the user approves.